**`background_tasks` and `session_crons` in Claude Code hook input**

`background_tasks` and `session_crons` are two fields that Claude Code 2.1.145 added to the input passed to hooks on the Stop and SubagentStop events. The release extended a second input as well: the JSON handed to the status line now includes GitHub repo and PR (pull request) information. That GitHub information is present when Claude Code detects it.